**We have about forty `client.messages.create(...)` call sites. How much of that do I rewrite to add OpenTelemetry tracing?**

None of it. The Anthropic SDK picks up whichever tracer provider your application has registered, so all forty calls stay exactly as written. A tracer provider is the OpenTelemetry object that creates spans and hands them to your exporter, and registering one is the work you need to do. Ordering is the thing to get right: registration must come before the first SDK call that you want traced. In Python, with `provider` already built:

```python
from anthropic import Anthropic
from opentelemetry import trace

trace.set_tracer_provider(provider)  # before the first call to trace

client = Anthropic()
message = client.messages.create(
    model="claude-opus-5-6",
    max_tokens=1024,
    messages=[{"role": "user", "content": "Hello, Claude"}],
)
```